**`drain` on the work poller**

`drain` (Go: `Drain`) is an option of the work poller, an SDK helper for self-hosted sandboxes in Claude Managed Agents, which is in beta on the Claude API and Claude Platform on AWS. The poller is `work.poller()` in Python, `new WorkPoller()` in TypeScript and `environments.NewWorkPoller()` in Go. It polls the work queue of a `self_hosted` environment and gives your code each claimed session. The `drain` option decides what happens when that queue has nothing left in it: the poller either stops polling at that point or keeps waiting for new work.